Mateus, a backend developer, wrote a Python script that asks Claude to invent sample inputs for a prompt. It grabs the first item of the reply with `response.content[0]`, and now and then that item is not the answer he wanted.

The Claude Cookbook recipe "Generate synthetic test data for your prompt template" (published August 16, 2024) avoids this. A Claude API response can start with a thinking block, so position zero is not guaranteed to hold the text. The recipe, which uses the Anthropic Python SDK with `claude-sonnet-5-5`, selects the first block whose type is `"text"`:

```python
import anthropic

CLIENT = anthropic.Anthropic()
response = CLIENT.messages.create(
    max_tokens=8000,
    messages=[{"role": "user", "content": "Write a sample support question."}],
    model="claude-sonnet-5-5",
)
message = next(block.text for block in response.content if block.type == "text")
```

Mateus replaces his index lookup with that last line, so his script picks the block by type instead of by position.